The Console URL `https://platform.claude.com/workspaces/default/sessions/{session.id}` opens a view for watching a Claude Managed Agents session. The last path segment is the id of the session object that `client.beta.sessions.create` returns in the Python SDK's beta namespace. In the Claude Cookbook's MongoDB Atlas fraud-review recipe, the printed id starts with `sesn_`, specifically `sesn_01LbAUC1V36CQS3Sk26eixTc`. The notebook prints the link right after it creates the session:

```python
print(f"Watch in Console: https://platform.claude.com/workspaces/default/sessions/{session.id}")
```